# How to rebuild your resources on a self-hosted Claude Managed Agents server

Use these steps when an application that runs on the hosted Claude Managed Agents service moves to a self-hosted server.

**1. Take an inventory.** List the agents, skills, vault credentials, and memory stores that the application uses. The self-hosted server keeps a separate database with nothing in it at first. You can't import resources from the hosted service, and past sessions can't be imported either.

**2. Replace cloud environments.** An attempt to create a cloud environment on your server fails with a `400` error. Create an environment of the `self_hosted` kind and deploy workers for it.

**3. Reuse workers if you have them.** A team that already runs self-hosted sandboxes with the hosted service can keep the same workers. They need reconfiguring so that they point at your server.

**4. Convert prebuilt skills.** The prebuilt skills are `docx`, `pdf`, `pptx`, and `xlsx`, and your server refuses any agent that names one of them. Get the skill's source from https://github.com/anthropics/skills and upload it as a custom skill.

**5. Create the remaining resources again.** Recreate the agents, your own skills, the vault credentials, and the memory stores from your inventory.

**6. Update your client.** Replace the hosted resource IDs in your client with the IDs of the resources that you just created.

**7. Check the result in the right console.** Resources on a self-hosted server never show up in the Claude Console. Open the console on your own server to view them.